**Checking out an existing branch or an outside directory for Claude Code**

Two needs fall outside the defaults of Claude Code's `--worktree` flag, which makes a new `worktree-<name>` branch under `.claude/worktrees/`. One is working on a particular branch that already exists, since `worktree.baseRef` doesn't accept a branch name. The other is keeping the working directory outside the repository. For both, create the worktree with Git yourself:

```bash
git worktree add ../project-bugfix fix-issue-456
git worktree add ../project-feature-a -b feature-a
```

The first line checks out the existing branch `fix-issue-456`, and the second uses `-b` to make a new branch called `feature-a`.